"Library defaults, not plant data" is the label Claude attaches to hours built from library feeds (`fusion_default`), which sit at the bottom rung, rung 4, when machine hours are ranked by source. Actuals carrying the `probable_standard` flag are likewise held back: they can never rank above geometry-derived hours at rung 3. Whatever rung supplies a figure, setup time and run time stay apart. These placement rules are part of the hours ladder in the quote-build skill of Anthropic's Claude for Manufacturing plugin.